**My agent revisits the same URL all day. Can element refs from an earlier visit be reused to skip `read_page`?**

No. In the Claude API's browser use tool (`browser_toolset_20260801`), a reference such as `ref_3` is tied to the tab that produced it. It expires when that tab navigates or its DOM changes materially.

The API has no way to notice a stale or unknown reference, so the check belongs in your executor, the code that drives your browser. When it no longer recognizes a reference, return an error result with `is_error: true` and text like this:

```text
Error: ref_3 is stale or not found on the current page. Re-read the page to get fresh references.
```

Claude, on supported models such as `claude-opus-5-5`, then reads the page again to get current references.